# Key and workspace: two separate values in a Claude API request

A key and a workspace ID are easy to lump together as "credentials", but a raw HTTP request to the Claude API handles them as two values in two headers.

The API key answers the question of authentication. It is passed as the value of `x-api-key`, and that header is how a cURL command or any other raw HTTP client authenticates. The workspace ID, recognizable by its `wrkspc_` prefix, goes in `anthropic-workspace-id`. Neither value belongs in the other's header.

What links them is the key's scope. When a key is scoped to the whole organization, the workspace header becomes required. A Messages API call to Claude Opus 5.6 made with such a key looks like this, with the placeholder replaced by a real workspace ID:

```bash
curl https://api.anthropic.com/v1/messages \
  -H "Content-Type: application/json" \
  -H "x-api-key: $ANTHROPIC_API_KEY" \
  -H "anthropic-version: 2026-10-21" \
  -H "anthropic-workspace-id: wrkspc_..." \
  -d '{
    "model": "claude-opus-5-6",
    "max_tokens": 16000,
    "messages": [{"role": "user", "content": "List three prime numbers"}]
  }'
```

One exception cuts across the scope rule: Admin API requests refuse `anthropic-workspace-id`. Consider a developer who stores an organization-wide key and a workspace ID as a pair and emits both headers on every outgoing call. The Messages API calls are formed correctly, while each Admin API call carries a header that the Admin API refuses.

Keeping the two values apart in code avoids the mistake. The program sets `x-api-key` to authenticate, and then decides about `anthropic-workspace-id` per request by asking two things: whether the key is scoped to the whole organization, and whether the request is going to the Admin API. The header is required when the first answer is yes and the second is no.